A platform engineer named Tobias is asked to review a request from the editorial staff, who want Claude to look up today's information on the web. Before he approves the AWS Web Search plugin from the Claude marketplace, he wants to know which Amazon service actually performs the lookups.

The service is Web Search on Amazon Bedrock AgentCore. The plugin's listing says it directly: "Give Claude current information from the web with Web Search on Amazon Bedrock AgentCore." So when the editors use AWS Web Search, the current web information that reaches Claude comes from that AgentCore search capability, which draws on an Amazon-operated web index. Tobias can record Amazon Bedrock AgentCore as the AWS service behind the plugin, and note that searches pass through an AgentCore Gateway in the company's own AWS account.